Some organizations asked Anthropic to stop emailing their members before there was a setting for it. An Owner of such a Claude Enterprise organization may find the control for feature, tip, and offer emails in the off position, although its default is on. Either choice is open from there: switch it on, or keep it as it is. The control in question is "Email updates from Anthropic."